After updating the `anthropic` gem, a Ruby developer who type-checks Claude API code may find that the type definitions have been improved. The Anthropic Ruby SDK classifies such improvements as non-breaking when they concern the non-runtime `*.rbi` and `*.rbs` files. For its version numbers, the package follows the conventions of semantic versioning, known as SemVer.